# Code review: an intake handler for key values that customers send back

**Context.** This Python helper belongs to a company on Claude Platform that registers customer-held encryption keys for Enterprise Frontier Safeguards (EFS, in beta). It collects the values a customer returns, such as an AWS KMS key ARN, and hands them to a script that calls the Admin API through the `ant` CLI.

```python
def clean(value):
    return value.strip()
```

**Comment 1 (blocking): whitespace trimming is not enough.** A customer-controlled string reaches `ant`, which interprets something like `@.env` as the name of a file and sends the file's contents. Allow only letters, digits, `:`, `/`, `.`, `-` and `_`:

```python
import re

ALLOWED = re.compile(r"[A-Za-z0-9:/._-]+")

def clean(value):
    value = value.strip()
    if not ALLOWED.fullmatch(value):
        raise ValueError("unexpected character in key value")
    return value
```

**Comment 2 (blocking): a well-formed value can still name someone else's key.** Nothing on Anthropic's side establishes who owns the key, and its owner controls the encryption of this customer's data. Before registration, match the AWS account, Google Cloud project or Azure tenant to what we have on record for the customer, or confirm it with a contact we already trust.

**Comment 3: the downstream script omits the customer and does too much.** When it creates and validates the external key, it must also set `user_profile_id` to the customer's profile ID. The same field is `userProfileId` in Java, `userProfileID` in PHP and `UserProfileID` in C# and Go. The script then proceeds to attach the key, and that call should be removed, because registration of a customer's key ends before the attach step.